**Q: I'm fairly new to GitHub Actions and want the Claude Code Base Action to run through Amazon Bedrock. How does my workflow actually log in to AWS first?**

Add an authentication step ahead of the Claude step. Bedrock use in the Claude Code Base Action requires OIDC (OpenID Connect) authentication, and the README handles it with `aws-actions/configure-aws-credentials@v4`:

```yaml
- name: Configure AWS Credentials (OIDC)
  uses: aws-actions/configure-aws-credentials@v4
  with:
    role-to-assume: ${{ secrets.AWS_ROLE_TO_ASSUME }}
    aws-region: us-west-2
```

The `role-to-assume` input names the AWS role, read here from a GitHub secret called `AWS_ROLE_TO_ASSUME`. The `aws-region` input sets the region, which is `us-west-2` in the README's example. After this step comes the `anthropics/claude-code-base-action@beta` step, which sets `use_bedrock: "true"` and a Bedrock-format model name.